# Support reply: starting Enterprise Frontier Safeguards from Claude Platform on AWS

*A customer wrote: "We use Claude Platform on AWS with Legacy ZDR, and a sister team uses Amazon Bedrock. How do we both get Enterprise Frontier Safeguards? Will last month's traffic be included, and can we use the Cyber Verification Program?"*

Hello,

Your two teams take different routes to Enterprise Frontier Safeguards (EFS), the beta that provides Zero Data Retention (ZDR) for eligible organizations.

**Access.** The Amazon Bedrock team obtains EFS through AWS. Your team uses the Programs page in the Claude Console. If **Enterprise Frontier Safeguards** is missing from that page, apply for it. After Anthropic confirms that your organization is eligible, an Organization Admin accepts the terms on the same page. A third route exists for Claude Models on Google Cloud (Google managed), where access comes through the Anthropic account team.

**Workspace.** Because you have Legacy ZDR on Claude Platform on AWS, you need a new workspace. Select **Enterprise Frontier Safeguards** while you are creating it. The same instruction applies to Legacy ZDR on Claude Models on Google Cloud (Anthropic managed).

**Last month's traffic.** It is not included. EFS begins to apply at the time your configuration takes effect. Whatever was written before then remains where it was written until it expires.

**Cyber Verification Program.** The program can be used with EFS, although only on some platforms. Each of your teams should confirm support for its own platform, since support on one platform does not establish support on the other.

Best regards,
Support